A security coordinator at a utility receives raw threat data that her team cannot read fast enough to respond to. She asks whether AI-written reports have mattered anywhere the stakes were high. Anthropic's case study on Stairwell points to one such case. In what it calls Security Reporting, Claude transforms raw security data into accessible reports that help teams quickly understand and respond to threats. According to the case study, this capability has proven crucial in Stairwell's work protecting presidential campaigns and critical infrastructure. Stairwell is a small North American cybersecurity company that uses the Claude Platform, and the claim concerns its own work.